**Forecasting 1,000 sessions on the plain 5-minute prompt cache, in Python**

Suppose a team wants a rough bill for 1,000 triage sessions on the Claude API using the 5-minute prompt cache with nothing keeping it warm. This Python script multiplies Anthropic's measured means for a 20-issue triage job, in USD per session:

```python
five_minute_cache = {
    "Claude Fable 5.1": {"no pauses": 2.42, "10% paused": 4.50, "every turn, 6 min": 22.89},
    "Claude Fable 5.2": {"no pauses": 2.18, "10% paused": 4.16, "every turn, 6 min": 20.36},
}

for model, schedules in five_minute_cache.items():
    for schedule, cost in schedules.items():
        print(model, schedule, round(cost * 1000))
```

The output runs from $2,420 to $22,890 USD for Claude Fable 5.1 and from $2,180 to $20,360 USD for Claude Fable 5.2. The pause pattern moves the total more than ninefold, far more than the model choice does.

Three cautions apply.

1. Use measured costs, not price ratios. Claude Fable 5.2's list prices per million tokens are $8 USD input, $10 USD 5-minute write, $16 USD 1-hour write, $0.20 USD cache read, and $40 USD output. Claude Fable 5.1 launched at $10, $12.50, $20, $0.25, and $50 USD. Each price is 20% lower, yet the measured no-pause session was about 10% cheaper.
2. Match the effort level. The Claude Fable 5.2 sessions ran at `high`, that model's default on the Messages API.
3. Check whether the 5-minute cache is the right setting at all. On Claude Fable 5.1, tests of August 23 and 26, 2026 placed the break-even with the 1-hour cache at 3.1% of turns paused, with `max_tokens` at 4,096 and costs taken from each response's `usage` fields at list prices. A workload pausing on 10% of turns is well beyond that point.